**`CLAUDE_CODE_DIM_BEHIND_DIALOGS`**

`CLAUDE_CODE_DIM_BEHIND_DIALOGS` controls a display behavior that arrived in Claude Code 2.1.353 (December 18, 2026). That release made dialogs such as `/model` dim the transcript in fullscreen, except on third-party providers. Setting the variable to `0` turns the dimming off:

```
CLAUDE_CODE_DIM_BEHIND_DIALOGS=0
```